**Test plan for a hand-written Claude Managed Agents pager**

The component under test fetches lists from Claude Managed Agents (beta) endpoints that use the `page`/`next_page` cursor scheme, which covers most of them. A cursor is an opaque string from an earlier response that marks a position in the list. Each case runs against stubbed responses.

| # | Stubbed situation | Expected behavior |
|---|---|---|
| 1 | Response has a non-null `next_page` | The next request sends that value unchanged as the `page` query parameter |
| 2 | `next_page` is `null` | The pager stops, because no more results exist |
| 3 | Caller changes `limit` (max items per page) mid-walk | The cursor is kept; `limit` may differ between requests |
| 4 | Caller changes a filter mid-walk | The cursor is kept; filters may differ too |
| 5 | Caller flips `order` from `asc` to `desc` | The cursor is discarded and the walk restarts |
| 6 | `prev_page` is `null` | Reported as the first page of a list that can go backward |
| 7 | `prev_page` key is missing | Reported as backward pagination unsupported |
| 8 | Response has both `has_more` and `next_page` | The pager stays on the `page` scheme |

Case 5 exists because a cursor encodes the `order` of the request that produced it, and the API answers a mismatch with 400. Only endpoints that support sorting accept `order`.

Cases 6 and 7 need a key-presence check, since a lookup that defaults to null would merge them. `GET /v1/sessions` is currently the only endpoint that sends the field.

Case 8 guards against scheme sniffing. `has_more` belongs to the `after_id`/`before_id` scheme but also appears on some `page` endpoints. Take fixture fields from each endpoint's reference page.